A Claude workspace that has never overridden its batch limits can still see a `batch` entry in its rate limit listing, showing the organization's `enqueued_batch_requests` value. Any group that applies to the workspace and has a value at the organization level can be listed this way, overridden or not, and a model group counts as applying once one or more of its models is accessible to the workspace. This one-entry-per-group view of `data` comes from passing `include_inherited=true` to the Rate Limits API's workspace list endpoint, `/v1/organizations/workspaces/{workspace_id}/rate_limits`, part of the Admin API.